Some applications expose no programmatic interface, so code has nothing to call. A Claude agent can still use them by working in a web browser or on a desktop. Anthropic's SDK support for this comes as two toolsets: the browser toolset for web browsers and the computer toolset for desktops. Both are in beta, and both ship in the Python SDK and the TypeScript SDK.